**Cost worksheet: what do `input_examples` add to a Claude Messages API request?**

`input_examples` is an optional field on a tool definition in the `tools` parameter. It holds an array of sample input objects, and the Claude API places them in the prompt beside the tool's schema. Since they become prompt content, they count as input tokens.

*Step 1: apply the rates.*

| Kind of example | Approximate input tokens |
| --- | --- |
| A few flat values | 100 |
| Nested objects | 200 |

*Step 2: count the entries.* Here is a definition that could be sent with a request to `claude-opus-5-6`:

```json
{
  "name": "get_weather",
  "description": "Get the current weather in a given location",
  "input_schema": {
    "type": "object",
    "properties": {
      "location": {"type": "string", "description": "The city and state, e.g. San Francisco, CA"},
      "unit": {"type": "string", "enum": ["celsius", "fahrenheit"], "description": "The unit of temperature"}
    },
    "required": ["location"]
  },
  "input_examples": [
    {"location": "San Francisco, CA", "unit": "fahrenheit"},
    {"location": "Tokyo, Japan", "unit": "celsius"},
    {"location": "New York, NY"}
  ]
}
```

All three entries are flat, so the estimate is roughly 300 tokens. Three nested entries would come to roughly 600.

*Step 3: check what each entry buys.* Examples give Claude patterns for three things: when an optional parameter belongs in a call, which formats to write values in, and how a complex input is structured. The New York entry earns its place by omitting `unit`, which demonstrates that the parameter is optional. The other two cover both values of the enum. The spend is most useful on complex tools, meaning ones with nested objects, optional parameters or format-sensitive inputs.

*Step 4: confirm the tool takes the field.* User-defined tools such as `get_weather` do. Among Anthropic-schema client tools, whose definitions are declared by a date-versioned `type`, only some do. The Claude tool reference has a Tool definition properties table, and its `input_examples` row lists which kinds of tools qualify.